**Our parent account has a mix of claude.ai workplaces and developer Console orgs. When I pull the list from the Compliance API, how can I tell which is which?**

Read the `organization_type` field on each object returned by `GET /v1/compliance/organizations`. Anthropic's Compliance API names three kinds. `claude_enterprise` marks a claude.ai organization on the Enterprise plan, and `claude_team` marks a claude.ai organization on the Team plan. `claude_platform` marks a Claude Console organization, so note that the Console value says "platform" rather than "console". The field is optional, it is null for any other kind of organization, and more values can be added, so treat an unrecognized one as null.